**Q: When a subagent's tool call needs my answer, which event stream shows the call, and which shows the result?**

They can differ. In a Claude Managed Agents session (beta, header `managed-agents-2026-04-01`) with async tools and several threads, a subagent's call that waits on you appears on the primary thread's stream immediately. A result that the server writes for it goes to the subagent's stream.

If you deny the call, or the server closes it, the primary stream also receives a copy of the error result. Two cautions apply. The copy can arrive ahead of the call's own event, so check for an existing result and never start a call that already has one. The copy might also be absent when the subagent's thread is archived.